A comic-script assistant prints "no reasoning for this page" the moment it receives a blank fragment from Claude's stream. Writers report that the message is sometimes followed by a full paragraph of reasoning, dumped all at once after a few tiny pieces.

Both effects are normal for streamed thinking on the Claude API. The fragments are `thinking_delta` events, and an empty one can arrive inside a block that also carries text, so it proves nothing about the block. Chunk sizes are uneven because the stream processes content in batches, which places large chunks between smaller ones. The verdict should wait for the block to close, as in this Python over one thinking block's parsed events:

```python
if event["type"] == "content_block_delta" and event["delta"]["type"] == "thinking_delta":
    text += event["delta"]["thinking"]
elif event["type"] == "content_block_stop":
    is_empty = text == ""
```

A block that does end up empty remains valid if it has a signature.